With US-only inference turned off, a Claude Enterprise organization's inference may be routed to servers in regions other than the United States. Inference here means the model processing that takes place when Claude generates a response. The reasons for this wider routing are speed and availability. Turning the setting on, which is possible on usage-based Enterprise plans, confines that processing to servers located in the US.